**Questions and answers on porting AI Companion code across Zoom Meeting SDK platforms**

These answers draw on the AI Companion reference in the partner-built Zoom plugin for Claude, published in Anthropic's knowledge-work-plugins repository.

*Does the AI Companion controller keep one name everywhere?*
No. It is `InMeetingAICompanionController` on Android, `MobileRTCAICompanionController` on iOS, `IMeetingAICompanionController` on Windows and `ZoomSDKMeetingAICompanionController` on macOS. Web support is limited and settings-based.

*What does each platform import?*
Android's Java code uses `import us.zoom.sdk.*`, iOS Swift uses `import MobileRTC`, Windows C++ uses `#include "zoom_sdk.h"`, and macOS Objective-C uses `#import <ZoomSDK/ZoomSDK.h>`.

*How is the controller obtained?*
Every native example gets a meeting service first and then requests the controller from it.

| Platform | Service | Controller call |
|---|---|---|
| Android | `ZoomSDK.getInstance().getInMeetingService()` | `inMeetingService.getInMeetingAICompanionController()` |
| iOS | `MobileRTC.shared().getMeetingService()` | `meetingService.getInMeetingAICompanionController()` |
| Windows | `SDKInterfaceWrap::GetInst().GetMeetingService()` | `meetingService->GetMeetingAICompanionController()` |
| macOS | `[[ZoomSDK sharedSDK] getMeetingService]` | `[meetingService getAICompanionController]` |

Android and iOS share a controller getter name, while the Windows and macOS getters each differ. On Windows the service is an `IMeetingService*` and the controller is an `IMeetingAICompanionController*`.

*How is status checked?*
iOS calls `isAICompanionEnabled()`, Windows calls the capitalized `IsAICompanionEnabled()`, and macOS sends `isAICompanionEnabled`, which returns a `BOOL`.

*In what form do available features arrive?*
On iOS, the result of `getAvailableFeatures()` is cast to `[MobileRTCAICompanionFeature]`, and `isFeatureAvailable(.smartSummary)` tests the meeting summary feature alone. On Windows, `GetAvailableFeatures()` gives an `IList<AICompanionFeature>*` that is read with `GetCount()` and `GetItem(i)`. On macOS, `getAvailableFeatures` gives an `NSArray` holding `NSNumber` values.